Material for a status report is scattered across tools: design reviews and decision documents sit in a knowledge base, action items in meeting transcription, asynchronous decisions and blockers in chat, and milestone status, completed work, blocked items and sprint progress in a project tracker. Claude is instructed to pull from each of these four tool categories, but only where that tool is connected. The instruction is step three of the stakeholder-update skill in Anthropic's Product Management plugin.